**A terminal outside the session: working on the main checkout**

A terminal outside the Claude Code session is the place to run a command that is meant to affect the main checkout while the session is isolated in a worktree. Inside such a session, Claude Code's worktree isolation checks refuse commands that would run in the main checkout, as well as Bash or Monitor commands that point git there. You therefore run the command yourself in that separate terminal instead of asking Claude to do it.